Rewriting history inside your own code, such as trimming a bulky search result from ten turns ago, invalidates every thinking block that sits after the edited turn on certain Claude models, and the Claude API can answer with a 400 error. The property behind this is called preserved thinking. Claude Fable 5.2, Claude Opus 5.5, Claude Sonnet 5.5 and Claude Haiku 5.5 all have it, so an agent running on any of them should leave earlier tool results untouched rather than prune them in the application.